**Walkthrough: one alert in Vega's detection skills loop**

Vega, an agentic cyber defense platform powered by Claude, built on Anthropic's Agent Skills format to introduce detection skills. This open standard, released at detectionskills.io, lets cyber defense engineers codify how to triage, investigate and optimize a detection. Security teams across platforms can use it to encode their judgment and share it with the community. The steps below follow a single alert, as Anthropic's case study on Vega describes the process.

1. **Authoring.** The skills are written when the detection is authored, and they are then applied to every alert.
2. **Triage.** When the detection fires, triage skills decide whether the alert escalates to an incident, with the reasoning attached.
3. **Investigation.** Before a human looks, investigation skills analyze the incident. They form a hypothesis, gather evidence and draft an explainable conclusion with recommended next actions.
4. **Optimization.** Approved verdicts are written back into the detection by optimization skills, so that it fires sharper next time.

Engineers sign off on every change.

Different parts of this work draw on different Claude model tiers. A confirmed alert carries the highest stakes and receives the deepest reasoning, whereas log analysis, summarization and similar high-volume work run on lighter, faster tiers. Vega CTO Eli Rozen said customers experience the arrangement as speed and precision at scale, and that it keeps Vega's unit economics reasonable.

The case study reports results across production deployments. Customers reclaimed roughly 67% of analyst time and completed investigations up to 44 times faster. They paid up to 82% less for data than with ingestion into a legacy security information and event management (SIEM) platform. For one Fortune 500 insurer, mean time to triage fell from 25 minutes to under 3.